**Confirm your identity** and **Share your email address** are the two lines a user reads on Claude's approval page when an app requests only who they are and their email. That page asks for no organization for these sign-in scopes. In the Sign in with Claude beta on Claude Platform, the request behind those lines is the scope string `openid email`; the user's name is obtained by also including `profile`.